Someone pressed Ctrl+C during `terraform apply` at a museum audio-guide company, just as a Claude Platform workspace for the research team was being created. The team's instinct is to run the command again.

With the Anthropic Terraform provider (`anthropics/anthropic`), that rerun can fail or create a duplicate, because the workspace might exist yet be missing from Terraform state. The same risk follows a server error or a dropped connection, since the provider doesn't retry most creates. Check for the object first. If it exists, import it:

```hcl
import {
  to = anthropic_workspace.research
  id = "wrkspc_01AbCdEf23GhIj"
}
```

If no resource block exists for it, generate one with `terraform plan -generate-config-out=generated.tf`. Generated configuration lacks secrets, skill files and sensitive URLs, which you add yourself. Each resource's Terraform Registry page shows its import ID. Run `terraform plan` to check the result, then `terraform apply` to finish the import.